Lucía's agent has to read and update tickets in her company's issue tracker. At present she describes the tracker's web addresses in the prompt and lets the agent assemble shell commands to reach them, which is awkward to maintain.

When the goal is structured tool access to an external service, the Claude Agent SDK feature to use is MCP, an open standard through which a connected server provides tools. Lucía configures an MCP server for the tracker through the `mcpServers` parameter, and Claude can then reach the service through tools. Other extension features serve different goals: skills supply reference material or reusable workflows, CLAUDE.md sets project conventions, and hooks run deterministic logic on tool calls. Like every enabled feature, MCP adds to the agent's context window.